**Q: I've never edited video in my life. If I use the Descript plugin for Claude, how do I tell it what to do?**

You describe the result you want. Descript's listing in the Claude marketplace puts the instruction as "Describe what you want" and gives three examples of what that can be: cleaning up a podcast episode, cutting an interview down to its best moments, or turning a webinar into short social clips. So a starting request could be as simple as asking for your interview to be trimmed to its strongest parts. Descript is a video and podcast editor that you direct from Claude, and if you later want hands-on control, the project can be opened in the Descript editor and finished by hand.